"Register cost in the objective" is the rule that keeps a Claude eval hillclimb (a round-by-round search for a better configuration) from getting more expensive unnoticed. An optimizer optimizes exactly what has been registered, and one measured search that climbed on quality alone raised cost per deliverable by 75%. When the goal is cost subject to quality, the three pre-registered adoption gates are the objective: quality band, cost margin and mechanism. They are written into the plan sign-off.